A language-tutoring app on Claude Sonnet 5.5 summarizes old lessons in its own code but resends the last six exchanges word for word, so the tutor can quote the student's recent sentences. After each summary, the reasoning in those exchanges fails validation.

Sonnet 5.5 has preserved thinking: a `thinking` block's signature records every message before it, and the summary has replaced those messages. When client-side compaction keeps a verbatim tail like this, the developer strips the `thinking` and `redacted_thinking` blocks from the retained turns before sending them to the Claude API. Text and tool calls stay.

The cost recurs. A rolling keep-last-N scheme loses the thinking of its retained turns at every compaction, so an app that compacts often pays often.